**Q: My coworker named their own repo's marketplace `claude-plugins-official`. I added it, and now Claude Code says "Marketplace is registered from an untrusted source" and the plugins are dead. Why?**

That name belongs to Anthropic's official tier. Claude Code accepts official names such as `claude-plugins-official`, and the community names `claude-community`, `claude-plugins-community`, and `healthcare`, for marketplaces sourced from `github.com/anthropics/` repositories. If a marketplace you added carries one of those names while its source is elsewhere, Claude Code refuses rather than warns: it quits loading the marketplace and every plugin you installed from it, and reports that error.

Run `claude plugin marketplace list` to confirm the source. A marketplace published by a coworker or your organization counts as third-party.